`ConfigChange` is a hook event in the Claude Agent SDK for TypeScript that fires when configuration files change during a session. Version 0.2.49 added it. The event enables enterprise security auditing of those changes, and it also allows settings changes to be blocked. Blocking is optional, so a hook on this event can be used for auditing alone.